Three contractors join a mental health app's engineering team and find no way to connect their github.com accounts for Claude Code cloud sessions. Their lead asks the Claude Enterprise Owner whether this can be fixed.

It can. The company applied the unified HIPAA configuration, the setting for organizations that handle protected health information under a Business Associate Agreement (BAA) with Anthropic, and applying it turns the built-in GitHub integration off. If developers need to connect a github.com account, GitHub can be turned back on at **Organization settings > Connectors** (claude.ai/admin-settings/connectors) by accepting the notice. The Owner should review the company's network policy first, because GitHub can open an outbound path from cloud sessions and the BAA doesn't cover data that leaves through it.